Oluwaseun finds an administrative key he doesn't recognize in a deployment script. The team's wiki page, where people are supposed to note new keys by hand, has not been edited in months.

The Compliance API keeps the record he needs. The activity type `admin_api_key_created` is logged when an admin API key is created, and he can list those events for the tenant:

```
GET /v1/compliance/activities?activity_types[]=admin_api_key_created
```

In each record, `admin_api_key_id` holds the tagged ID of the created key. The `actor` object shows who or what created it, and `created_at` gives the time. An optional `scopes` array lists the scopes granted to the key and is empty for legacy non-scoped admin keys. Results come newest-first by default, and adding `order=asc` gives Oluwaseun the creations from oldest to newest for rebuilding the wiki page.